# What a failed write leaves behind in the Claude Tag API

A client that changes settings through the Claude Tag API (a beta for Claude Enterprise organizations only) has to ask one question after each failure: did the change land? The statuses `409`, `500` and `503` answer it with different degrees of certainty.

**`409` nearly always means that nothing was applied.** When it carries no value in `error.details.error_code`, another actor modified or removed the resource while the request was running. The client reads the resource again and resends only if the change is still wanted. A competing change that completes between the client's read and its write does not trigger this status.

Two cases break the "nothing applied" rule:

- A channel setup request can leave the channel set up, and it reports this with `slack_channel_set_up_settings_conflict`.
- A change to the reply mode of a channel shared across workspaces of an Enterprise Grid might have taken effect. Reading the channel settles it.

**`503` does not say.** The condition is usually temporary, and a `500`, which is an internal error, gets the same handling. The client resends the identical request with exponential backoff and a capped number of attempts. That rule excludes requests that create a Bundle and requests for a Bundle's repositories or plugins. (A Bundle holds repositories, plugins, credentials and domain entries.)

What is known afterward depends on the request:

| Request that got `503` | What to expect |
| --- | --- |
| Channel setup | No error code, and the channel might already be set up |
| Add a credential | The resend returns `credential_already_exists` if the first try was stored |
| Add a domain entry | The resend returns `domain_already_exists` if the first try was stored |
| `DELETE` | A `404` on the resend means the resource is gone; for a credential, first check that its ID didn't change |